When a cloud account should no longer be tied to an Anthropic organization, or belongs under a different one, removing Anthropic's verification access won't achieve it. That action takes away the access but keeps the link that you made in the Verification Portal. Neither unlinking nor moving is something you can carry out on your own. Send the request to your Anthropic account team or to Anthropic support.